**Support reply: Microsoft Foundry on Azure, Claude Fable 5.1, and inherited thinking blocks**

> We call Claude Sonnet 5.6 through Microsoft Foundry, hosted on Azure. Would Claude Fable 5.1 have preserved thinking there? Also, some conversations we continue were started by a vendor's organization that is no longer in good standing. Will those requests fail?

On the first question, no listing exists. Preserved thinking, which determines the earlier thinking blocks that a model can use when you resend them, is available in the Messages API on the Azure hosting for four models: Claude Opus 5.5, Claude Sonnet 5.6, Claude Sonnet 5.5, and Claude Haiku 5.5. Claude Fable models, Claude Mythos models, and Claude Opus 5.6 are not among them. Microsoft Foundry (hosted on Anthropic) lists all nine supported models, Claude Fable 5.1 included.

The Azure hosting is in fact the one listed platform where Claude Fable 5.1 lacks the feature. Your current model also has exactly one gap, should you ever move: Claude Sonnet 5.6 is unlisted on Amazon Bedrock, though it is listed on Amazon Bedrock (bedrock-runtime).

On the second question, the vendor's status can cost you reasoning. On Microsoft Foundry your account is your organization, so the vendor's blocks come from another account. The API can drop such blocks once that account is out of good standing. The drop causes no failure, and Claude Sonnet 5.6 answers without what those blocks contained.

Changing to Claude Fable 5.1 would not exempt you. The rule covers requests to Claude Fable and Claude Mythos models, Claude Opus 5.6, 5.5, and 5, Claude Sonnet 5.6 and 5.5, and Claude Haiku 5.5.